**Getting a Claude tool schema from a Python function**

A tool for Claude needs a schema that describes its inputs. In the Anthropic Python SDK, that schema can be generated from an ordinary function: the signature and the docstring together provide the material. The image zoom function in the Claude Cookbook follows this route, explaining `x1`, `y1`, `x2`, `y2` and `image_index` one by one in the `Args:` part of its docstring. The decorator that performs the generation is `@beta_tool`, made available by this import:

```python
from anthropic import beta_tool
```

The decorated function is then passed in the `tools` list of `client.beta.messages.tool_runner`.